**Google Cloud offers Claude in a Google managed and an Anthropic managed form. Do they name Claude Opus 5 differently?**

They use the same name. Claude Models on Google Cloud (Google managed) and Claude Models on Google Cloud (Anthropic managed) both identify Claude Opus 5 as `claude-opus-5`. That ID works on five platforms in total, the other three being the Claude API, Microsoft Foundry and Claude Platform on AWS. A single constant in your configuration covers the model name on all five. Amazon Bedrock is the exception: there Claude Opus 5 is `anthropic.claude-opus-5`, and on Amazon Bedrock (bedrock-runtime) it is `global.anthropic.claude-opus-5`.